# How Claude Code Finds, Loads and Ships Plugin Skills

A skill is a modular package of instructions and resources that extends Claude with specialized knowledge, workflows and tools. The skill-development skill in Anthropic's plugin-dev plugin (repository anthropics/claude-plugins-official) describes how skills fit into a Claude Code plugin.

Skills live in the plugin's `skills/` directory, next to the manifest at `.claude-plugin/plugin.json` and the `commands/` and `agents/` directories. Each skill gets a subdirectory of its own:

```
my-plugin/
├── .claude-plugin/
│   └── plugin.json
├── commands/
├── agents/
└── skills/
    └── my-skill/
        ├── SKILL.md
        ├── references/
        ├── examples/
        └── scripts/
```

Discovery is automatic. Claude Code scans `skills/` and finds the subdirectories that contain a `SKILL.md` file. Loading then happens in three stages. The metadata, meaning the skill's name and description, is always loaded. The body of `SKILL.md` is loaded when the skill triggers. References and examples are loaded when they are needed.

Distribution requires no packaging step. Plugin skills travel as part of the plugin rather than as separate ZIP files, so users receive the skills when they install the plugin.

Testing follows the same route: the author installs the plugin locally, pointing Claude Code at its directory.

```bash
cc --plugin-dir /path/to/plugin
```

With the plugin in place, the author asks questions that should trigger the skill and verifies that the skill loads correctly.